**Checking the answers before the profile is written: the law-student cold-start interview**

The law-student plugin in Anthropic's claude-for-legal repository is set up through a skill called cold-start-interview. The skill asks about one student's classes, bar jurisdiction, learning style and study materials, then records the answers in a configuration file known as the practice profile. Between the last question and the writing of that file, it tells Claude to re-read every captured answer in order, looking for three kinds of problem.

The first is contradiction. The interview asks students to choose a default learning style: drill-me, in which Claude asks questions and pushes back without giving the answer, or explain-to-me, in which it explains first and tests afterward. A student might choose drill-me and also say "I panic under pressure." Claude is instructed to surface both statements and ask which one governs the default.

The second is drifted specifics, meaning professor names, class abbreviations or dates that changed between one part of the interview and another. For these, Claude confirms the final values.

The third is skipped gaps worth naming, such as a class with no exam format captured or a bar jurisdiction mentioned with no target date. The skill has Claude offer to fill these immediately rather than leave them for a later re-interview with the `--redo` flag.

Once the re-read is done, the profile is written according to the template at `${CLAUDE_PLUGIN_ROOT}/CLAUDE.md`. It is kept short because it describes one person. The finished configuration is saved at:

```
~/.claude/plugins/config/claude-for-legal/law-student/CLAUDE.md
```

That file is plain text, and the student can read and edit it directly.